**File Management and Folder Operations in the Kiteworks MCP Server, Compared**

The Kiteworks MCP Server, a Claude marketplace plugin, lets Large Language Model (LLM) applications work with a Kiteworks instance over the Model Context Protocol (MCP). Its listing says that AI assistants can manage files, folders, and user information in that environment with enterprise-grade security maintained. Two of its key feature groups, File Management and Folder Operations, overlap in part and differ in the rest.

| Action | Listed for files | Listed for folders |
|---|---|---|
| Upload | Yes | No |
| Download | Yes | No |
| Read contents | Yes | No |
| Navigate hierarchies | No | Yes |
| Create | Yes, from content | Yes |
| Rename | Yes | Yes |
| Move | Yes | Yes |
| Delete | Yes | Yes |

File Management has seven listed actions and Folder Operations has five. Renaming, moving, and deleting appear in both groups under the same words. Creation appears in both as well, but the wording differs: a file is created "from content", while for a folder the action is simply "create".

The remaining actions are listed under one group only. Uploading, downloading, and reading contents are file actions. Navigating hierarchies is a folder action, and it is how an assistant moves through the folder structure of the instance.

The table reflects the feature summary on the marketplace listing. The server's documentation, which the listing links to, is at https://developer.kiteworks.com/mcp-landing-page.htm.